**I don't want subagents at all, only a stronger model my agent can ask for advice. But the advisor goes in `multiagent`, so don't I need at least one specialist in there?**

You don't. In Claude Managed Agents (beta, `managed-agents-2026-04-01`), the roster at `multiagent.agents` is valid when the advisor entry is its only member. An agent set up that way consults the advisor, a more capable model that returns guidance mid-turn, and spawns no subagents. This Python argument to `client.beta.agents.create` is a complete roster:

```python
multiagent={
    "type": "coordinator",
    "agents": [{"type": "advisor", "model": "claude-opus-5-5"}],
}
```

Specialists can sit beside the advisor in the same list when you want them. The pairing of your agent's model with the advisor model still has to be one the platform allows.